`ending_at` is an optional date-time query parameter of `GET /v1/organizations/analytics/usage_report`, the legacy Claude Enterprise endpoint for token usage over time. It sets the end of the range and is exclusive. When it is omitted, the range ends at the earlier of two moments: now, or `starting_at` + 31 days, where `starting_at` is the inclusive start. The range may span at most 31 days. This request covers all of March 2026 in UTC, which is exactly 31 days.

```http
GET /v1/organizations/analytics/usage_report?starting_at=2026-03-01T00:00:00Z&ending_at=2026-04-01T00:00:00Z
```